**Q: I want to read our rate limits and list API keys by script. We're on claude.ai's Enterprise plan. Possible with the Admin API?**

Not from a Claude Enterprise organization. The Admin API endpoints for rate limits, API keys and workspaces are available to Claude Console (Claude Platform) organizations only. The same holds for the remaining endpoints on the Admin API page, apart from those that both organization types share.

The shared ones are members, invites, the IP allowlist (in beta), and usage and cost reports through the Usage and Cost Analytics API. If your company also has a Claude Console organization, its workspaces, API keys and rate limits can be reached with that organization's Admin API key, which differs from an Enterprise one.